`sessions.create()` is the call that starts a Claude Managed Agents session, and it is what a handler for a third-party webhook invokes. When GitHub, for instance, sends a push webhook to your server, your application receives that request like any other and calls `sessions.create()` itself. The inbound request has no Anthropic-specific wire format. It is separate from Managed Agents webhooks, which are notifications that Anthropic sends to you about session and vault state.